At a property-management firm, a developer maintains tenant-email agents on a server the firm hosts. He has traced a `model is not supported` error to the server being unable to read which models Amazon Bedrock offers. The team that could fix that access is busy, and he has left the agents on an older model as a stopgap.

A model entry gets around the wait. On a self-hosted Claude Managed Agents server with `inference.provider` set to `bedrock` or `anthropic`, the server usually finds a model newer than its release in the provider's model list. When the list can't be read, adding a model entry to the server's settings lets it use the model without the list.

The entry should set `effort_default`. Left unset, the model can inherit an earlier model's default effort level. He restarts the servers after the change.